# Questions an Engineering Manager Asks About Claude's Feedback Loop

In Claude Academy's AI-native SDLC playbook, a feedback loop is a check (tests, a build, or a screenshot) that a Claude coding session runs on its own work.

**Why isn't our existing CI and QA process enough?**
Its signals come late. CI answers minutes after the code is written, a tester days after, and production weeks after. When an agent writes the code, that delay leaves a person checking all of its output, and the person turns into the bottleneck. A session with a feedback loop keeps iterating until the check passes, so the engineer receives work that has already passed.

**What is the earliest sign that it is working?**
Watch the first-pass CI success rate for agent-written changes. It is the leading indicator, and the CI system already supports it.

**What should we track over a longer period?**
There are two lagging indicators. Review time per pull request (PR) comes from the PR metadata and should fall once tests catch what reviewers used to catch. The change failure rate comes from an incident tracker.

**What does the reviewer actually see?**
The code owner who reviews and approves the PR sees toolchain evidence that Claude ran and pasted: the literal `make test` output, the build log, or the screenshot diff. It is logged in the PR's check run and in the session transcript, and a later auditor can see it too. With that attached, the code owner can concentrate on intent and risk.

**Will that evidence show up in our observability stack?**
It will not by default, because the OpenTelemetry export omits prompts, responses, and tool output. If the stack needs the evidence, review the content logging settings, and bear in mind that they can capture sensitive data and truncate long output.